Choosing between an Anthropic client SDK and raw HTTP decides who processes a streamed Claude Messages API response. The SDKs are the advised route. Going direct means writing handlers for the whole sequence:

1. `message_start`
2. Potentially several content blocks, each with `content_block_start`, potentially several `content_block_delta` events and `content_block_stop`
3. At least one `message_delta`
4. `message_stop`

Those handlers also need to allow for `ping` events mixed in among the others.